**Design note: labels for a linked billing refusal dashboard**

*Goal.* Chart the refusals that the Claude API returns when we bill customers through linked billing (Claude Platform OAuth, beta). Traffic uses both `/v1/messages` and `/v1/chat/completions`.

*Decision 1: label by endpoint first.* On `/v1/messages`, the label is `error.details.error_code`. `/v1/chat/completions` sends no such code. There, `error.type` is `invalid_request_error`, which makes it a poor label, and `error.code` holds the error type, such as `billing_error`. The label for that endpoint is the HTTP status plus `error.code`.

*Decision 2: accept coarser buckets on `/v1/chat/completions`.* The two `402` errors look alike on it, and the `403` errors do too. Each bucket lists every error that fits, and the responder works through all of them.

*Decision 3: treat an access token's `401` separately.* It has the `/v1/messages` form and the `request-id` header on both endpoints, so the parser expects that shape even on chat completions traffic.

*Decision 4: one panel for two `403` codes.* `user_profile_billing_not_authorized` and `user_profile_not_billable` overlap. A request that fits causes of both, for example one with the wrong credential for a customer who isn't linked, can get either. Separate alerts would split one problem in two. The shared panel tells responders to check the other code's causes when the first code's causes don't explain a refusal.

*Decision 5: keep the evidence behind each count.* Every refusal is logged with the whole `error.message` and its request ID, taken from `request-id` on `/v1/messages` and from `x-request-id` on `/v1/chat/completions`, apart from the `401` case above.